**Design note: making an MCP App feel native in Claude**

An MCP App is an interactive interface that appears in Claude's conversational flow. The goal for its appearance is to feel native to that environment while keeping a consistent visual hierarchy and meeting accessibility standards. Brand identity still has room, through accent colors, custom controls, and the content itself. Three decisions follow for our app.

**Themes.** Every view has to support both light and dark themes. We take colors from the host's style tokens, the values Claude supplies for styling, because they adapt to the theme automatically. Colors are never hardcoded. Each view gets tested in both modes.

**Loading.** While content loads, we show a skeleton screen, a placeholder that follows the layout structure of the final content. A card that will hold a title and two rows gets a skeleton with that same arrangement, so the real content replaces it smoothly. We avoid spinners for inline content, since skeletons feel more native there.

**Expansion on mobile.** An inline card expands to fullscreen with a smooth transition. When the user closes fullscreen, the conversation reappears at the scroll position where they left it. Our part is to make the expansion discoverable with a clear visual affordance, meaning a cue that shows the action is available. A fullscreen button and tap-to-expand are both suitable, and we chose the button.